**Higher OpenTelemetry totals without more use**

Administrators watching Claude Code's OpenTelemetry numbers on a third-party Claude Desktop deployment could see them climb after December 17, 2026, even if people worked no more than before. Version 19.39161.1 started counting all billed replies, and stopped and retried ones were now part of the count. A retried request also produced more than one record, since every try was reported separately. To find what a request came to overall, administrators summed its `api_request` events.